`runner.PushMessages(...)` is how C# code supplies its own history to the Claude API's beta tool runner. Because the call suppresses the automatic append, the loop body locates the tool use block, runs the tool (here `getWeatherTool`) and pushes the assistant turn, the tool result and any follow-up. Turns with no tool call to run are skipped with `continue`, which leaves state untouched.

```csharp
await foreach (var message in runner)
{
    var toolUseBlock = message
        .Content.Select(block => block.TryPickToolUse(out var toolUse) ? toolUse : null)
        .FirstOrDefault(toolUse => toolUse is not null);

    if (message.StopReason != "tool_use" || toolUseBlock is null)
    {
        continue;
    }

    var toolResult = new BetaToolResultBlockParam(toolUseBlock.ID)
    {
        Content = await getWeatherTool.ExecuteAsync(toolUseBlock, default),
    };

    runner.PushMessages(
        new BetaAssistantMessageParam
        {
            Content = new BetaMessageContentParam(
                JsonSerializer.SerializeToElement(
                    message.Content.Select(block => block.Json).ToArray()
                )
            ),
        },
        new BetaUserMessageParam { Content = new List<BetaContentBlockParam> { toolResult } },
        new BetaUserMessageParam { Content = "Please be concise in your response." }
    );
}
```